On a real estate agency's virtual tour page, the spot reserved for the video call shows either nothing or a cut-off strip. The designer who coded the page used a flex layout and wonders whether the video component itself is broken.

The component is the Zoom Video SDK UI Toolkit (Web), and its container is the likelier culprit. The Zoom plugin, a partner-built Claude plugin in the anthropics/knowledge-work-plugins GitHub repository, treats this under "UI Renders Blank / Cropped" on its UI Toolkit troubleshooting page. The common cause it gives is that the container, the element the toolkit renders into, has no height. It notes that this is common in flex layouts.

The fix is to ensure the container has an explicit height. The page's example value, applied in the container's CSS, is:

```css
height: 100vh
```